**Q: I'm new to this API and writing a parser for the Claude Tag bundle list. What does the top level of the response look like, and how can I tell when I've reached the end?**

A response from the Claude API's beta List Bundles endpoint, `GET /v1/organizations/claude_tag/bundles`, has two fields. The first, `data`, is an array of `BetaClaudeTagBundle` objects holding the Bundles on the current page, newest first. The second, `next_page`, is either a string or null. When it is a string, it is the cursor for the next page, and you send it back in the `page` query parameter. On the last page `next_page` is null, so your parser must accept null there and can use it as the signal to stop.